# Worked example: a week of entries and one mistake

This example follows a law school clinic student using `/client-comms-log`, the skill in the legal-clinic plugin of Anthropic's claude-for-legal repository that keeps a per-case log of client contacts. The skill takes its arguments in this shape:

```
[case-id] [--add (default) | --read | --summary | --patterns]
```

**Monday.** The student drafts a letter with `/client-letter` and sends it. The integration guidance for this moment, after generation and sending, is to offer to log the letter as an outgoing communication. The student accepts, reviews the formatted entry and confirms it, since the skill asks for confirmation before writing.

**Tuesday.** The student runs `/status client` to produce a client-facing status summary. Here too the guidance is to offer a log entry, on the grounds that such summaries often go to clients.

**Wednesday.** The client phones and the student forgets to record it. The skill has no way of knowing about a call that was never logged, and it does not enforce log discipline. Its documentation treats log hygiene as a matter of clinic culture and limits the skill's role to making logging easy.

**Thursday.** Reading recent entries with `--read`, the student sees that Monday's entry gives the medium as `email` when it should say `letter`. The old entry stays as written. The log is append-only, so the student adds a new entry that references Monday's and states the correction. According to the skill, "The integrity of the log depends on not rewriting history."